Creating a 3D design on Blender and printing it on a 3D printer is a job that an AI model can do when it is connected to both systems. The result is a printed object made from the model's own design. What can make this possible is the Model Context Protocol (MCP), which standardizes how AI applications connect to external systems.